**The `none` option of `tool_choice`**

`none` is the `tool_choice` type in the Claude Messages API under which Claude can't call tools. It is what applies by default when a request provides no tools. Once a request does provide tools, the default becomes `auto`, where Claude determines whether to call one. Selecting `none` explicitly in the Python SDK takes this argument to `client.messages.create`:

```python
tool_choice={"type": "none"}
```